**Q: If `<system-reminder>` text in a user turn caches just as well as a system-role message, is there any real reason to switch?**

Yes: resistance to prompt injection. You're right that the two have the same prompt caching profile in the Claude API. They differ in who can produce them. Text inside user or tool content can be forged by anything that writes to user-visible input, so someone could supply their own `<system-reminder>` block that imitates yours.

A `{"role": "system", "content": "..."}` entry appended to `messages[]` mid-conversation is the non-spoofable operator channel, which makes it the injection-safe replacement for that pattern. Switch wherever the model and platform support it, as Claude Opus 5.5 and Claude Fable 5.2 do on supporting platforms. Claude Sonnet 5 doesn't offer it.